**Native tables or charts, not prose or HTML, for slide financials**

Revenue, margins and valuation figures on a strip profile (a compact company profile for pitch books) belong in a native PptxGenJS table or chart. A table is added with `slide.addTable()`, taking rows such as this sample one:

```javascript
['Revenue', '$51.4B', '$54.2B']
```

Writing the numbers as a plain-text financial note counts as incorrect, and so does an HTML table that fails to convert properly to PowerPoint. The rule, "NEVER plain text prose or HTML tables", is what fsi-strip-profile tells Claude; that skill is part of the investment-banking plugin in Anthropic's anthropics/financial-services GitHub repository.